A pool cleaning company wants Claude to check customer records before routes are planned. The CRM accepts signed-token logins, and the developer prefers loading the key from a file over pasting it into a request.

The Claude Tag API (beta; only Claude Enterprise organizations have it) stores this as an `oauth2_jwt_bearer` credential, where Claude Tag signs a JWT and exchanges it for an access token. In the Python SDK:

```python
from pathlib import Path

import anthropic

client = anthropic.Anthropic()

credential = client.beta.organization.claude_tag.bundles.credentials.create(
    "capp_011CZkZjLP1cWxj5EtMmdgbq",
    display_name="Customer records",
    allowed_hosts=["crm.example.com"],
    auth={
        "type": "oauth2_jwt_bearer",
        "private_key": Path("private-key.pem").read_text(),
        "token_endpoint": "https://login.example.com/oauth2/token",
        "issuer": "crm-client",
        "audience": "https://login.example.com",
    },
)

print(credential.id)
```

The first argument, the `capp_` value, is the ID of the Bundle that will hold the credential. The file must contain an unencrypted RSA key in PEM format. Requests need an Enterprise Admin API key, and the last line prints the new credential's ID.